An end customer, meaning a customer of a Claude Platform vendor, might follow the vendor's enrollment link to the Verification Portal and wonder which form requests zero data retention (ZDR) from Anthropic. Needing only ZDR doesn't change the answer. The customer opens **Programs** in the portal and completes the Enterprise Frontier Safeguards application.